A workspace with a present or past link to a user profile has messages that no credential can read, whether it is a key or an access token. Separately, messages in the organization carrying a platform's customer traffic are unreadable with an access token. For a platform that offers Enterprise Frontier Safeguards (EFS) on Claude Platform, these are the two situations in which repeating the read request doesn't clear the 404 error.